Rosa builds an agent on the Claude API that surveys supplier catalogs for a furniture importer. The job takes several days, so each morning she pastes yesterday's findings into the first message by hand, and that pasted block keeps growing.

The Claude API's memory tool, whose type is `memory_20250818`, replaces this routine. It is structured note-taking: the agent writes to persistent external storage, a directory called `/memories`, and reads from it later. Progress carries across tasks and sessions without everything sitting in active context, meaning the tokens the model processes on each turn.

Rosa enables the `memory_20250818` tool for her agent and tells it in the task to save its comparative findings to `/memories` so a follow-up session can build on them. Every read and write costs a tool call, and later sessions get only what the agent chose to save.